Before merging a change, Wen wants to see his transcript storage work against a real object store, yet he has no cloud bucket to experiment on. The reference S3 session-store adapter for the Claude Agent SDK for TypeScript has live tests that can run against MinIO, started locally in Docker. He launches the server, creates a bucket named `test` with the `minio/mc` client, and runs the tests from the adapter's directory:

```bash
docker run -d -p 9000:9000 minio/minio server /data
docker run --rm --network host minio/mc \
  sh -c 'mc alias set local http://localhost:9000 minioadmin minioadmin && mc mb local/test'

cd examples/session-stores/s3
npm install
SESSION_STORE_S3_ENDPOINT=http://localhost:9000 \
SESSION_STORE_S3_BUCKET=test \
SESSION_STORE_S3_ACCESS_KEY=minioadmin \
SESSION_STORE_S3_SECRET_KEY=minioadmin \
  npm run test:live
```

The four `SESSION_STORE_S3_*` variables supply the endpoint, bucket, access key and secret key, and the live tests are gated on them. Passing the conformance suite shows correctness, not resilience, so this reference adapter still needs load testing before production use.